**What `inferenceMaxTokensPerWindow` counts in Code sessions**

`inferenceMaxTokensPerWindow` sets the token budget that Claude Desktop on 3P shares across chats, tasks, and Code sessions. In Code sessions, these tokens also count toward it:

- Claude Desktop 5.1231.0 or later: tokens from subagents and from conversation compaction.
- Claude Desktop 6.6395.0 or later: tokens from Claude Code's built-in safety check in **Auto mode**, and tokens from responses that users stop partway.